A phone-ordering bot for a bakery has a homemade tool named `wait` that puts a caller on hold. The developer now wants slow cake-design quotes to report back later while the chat goes on, and adds the platform's own tool for that. The next Claude Messages API request fails with a 400 `invalid_request_error`: `Tool names must be unique`.

The added entry is the wait tool, which belongs to async tools. A request needs it in `tools` whenever `messages` contain a running result (`status: "running"`) or a late result (one that follows an earlier result of the same call). Its name is always `wait`, so it collides with the bakery's tool, and the two can't both be listed in `tools`.

The custom tool has to give way. Rename it in `tools`, say to `hold_caller`, and rename its earlier calls in `messages` to match.